**Do I lose Console memory features by self-hosting?**

*We're moving Managed Agents sessions from cloud environments to our own sandboxes. Will I still be able to inspect memories, and how do I see what the agent does with them?*

Those features carry over. With Claude Managed Agents (beta), sessions in self-hosted sandboxes get memory versions and redaction just as cloud sessions do. Viewing and editing memories in the Claude Console also behaves the same way.

To follow the agent's activity, watch the session's event stream. Memory reads and writes show up there as ordinary tool events, since the agent works on memories through its normal file tools.